**Q: Is there an API call that shows me the review cases Anthropic has sent my organizations, and what kind of key do I need?**

Yes. The Claude API has a beta endpoint called List Review Cases, at `GET /v1/compliance/review/cases`. A compliance review case is a record that Anthropic sends about flagged messages from an organization. The endpoint covers every organization that your API key can reach, so one call isn't limited to a single organization. Without any sort parameters, the newest cases come first.

An Admin API key that has the `read:compliance_review_cases` scope can call it:

```bash
curl https://api.anthropic.com/v1/compliance/review/cases \
    -H 'anthropic-version: 2026-10-21' \
    -H "Authorization: Bearer $ANTHROPIC_API_KEY"
```

The cases arrive in the response's `data` array.